Specialist agents with narrow prompts and narrow tool sets are a good use of Claude Managed Agents multiagent sessions (beta), as an alternative to one agent holding every tool. Each specialist runs in its own thread with the system prompt and tools from its own config, and a coordinator agent delegates to it. A read-only code reviewer, for instance, can be limited to three tools with this `tools` argument in the Python SDK:

```python
tools=[{"type": "agent_toolset_20260401",
        "default_config": {"enabled": False, "permission_policy": {"type": "auto"}},
        "configs": [{"name": n, "enabled": True} for n in ("read", "glob", "grep")]}]
```